`tile/entries/{index}`, under `/v1/compliance/transparency_log/` in the Compliance API, serves entry bundles, and their content is event plaintext: the canonical bytes of each Access Transparency event recorded in the transparency log (beta). Since this endpoint exposes the events themselves, the Activity Feed's scope is required across the whole transparency log surface and not for entry bundles alone.